**Q: If I start something in Claude's Chrome side panel on my laptop, is it stuck on that machine, or can I pick it up on my phone later?**

You can pick it up elsewhere, provided your Claude in Chrome side panel runs as a Claude Cowork session. That is the case on Max, Ultra, and Team plans, on Pro plans as the rollout reaches you, and on Enterprise plans where an admin has enabled it.

Each side panel session is then saved in your history like any other Cowork session. Sessions live with your Claude account rather than with the machine you started on, so you can continue one on the web, in Claude Desktop, or on Claude Mobile. The extension itself is not supported on mobile devices.